**Can I roll back temporarily to last month's plugin version while support looks at our `registration_pending` errors, then return to how things were?**

You can roll back, but part of it is permanent. If you have stopped retrying and an earlier version worked, set the plugin's `served_version_id` to that version through the Plugins API. The server registers that version's skills with claude.ai again, which is the step that makes them usable by members.

Setting `served_version_id` pins the plugin, and pinning cannot be undone. From then on, a new version is served only when someone chooses it, so once the problem is solved you upload the files as a new version and set `served_version_id` to it yourself.